`sessions.update()` does not merge arrays in Claude Managed Agents (beta): the `tools` array that it receives stands in for the old one completely. Appending a tool is consequently a read-modify-write on an `idle` session. First `GET` the session, then add the new entry to its tools list, and finally `POST` the full list back. During the edit, leave the toolset's `default_config` and `configs` in place, along with each custom tool's `permission_policy`. Without them the policy falls back to `always_allow` and the web tools are re-enabled.